**`msg_...` or `toolu_...`: which one goes in `tool_use_id`?**

*The response has two IDs. I've been using the top-level one.*

Switch to the `toolu_` value. The Claude Messages API pairs a result with its call through the `id` inside the `tool_use` block, the content block in which Claude requests the tool. The top-level `id`, such as `msg_014p7gG3wDgGV9EUtLvnow3U`, belongs to the response message and is not the value to repeat. Given this call:

```json
{
  "type": "tool_use",
  "id": "toolu_01T1x1fJ34qAmk2tNTrN7Up6",
  "name": "get_weather",
  "input": { "city": "San Francisco" }
}
```

the `tool_result` block that reports the output carries the same ID:

```json
{
  "type": "tool_result",
  "tool_use_id": "toolu_01T1x1fJ34qAmk2tNTrN7Up6",
  "content": "Morning fog, then sun. High of 64°F, wind 15 mph."
}
```